**Where to apply for CVP and the first choice to make**

Business or individual is a choice that deserves care, since the verification type an applicant picks affects their application. Individuals, for instance, can apply only for Defense Access. Along with verification, the application covers the tier being requested, whatever evidence that tier calls for, and the program terms. A security professional completes all of this for Anthropic's Cyber Verification Program (CVP) at portal.anthropic.com/programs, the address of the Verification Portal.